**Tracing a tool call that pauses for a question**

While reading logs from a meeting-room booking tool, Rafael, who is new to MCP client development, sees the same call twice with different ids. In between, the user was asked how many people would attend. He suspects a duplicate-send bug.

The log shows the normal flow of form mode elicitation, the Model Context Protocol feature (specification 2026-07-28) that lets servers collect structured data through the client:

1. The client sends `tools/call` with id 1.
2. The server needs more information and replies with an `InputRequiredResult` containing `elicitation/create` in form mode.
3. The client presents elicitation UI, and the user provides the requested information.
4. The client retries `tools/call` with a new id, 2, plus the user's response.
5. The server returns the result for id 2.

The second call is the retry that carries the answer, placed in `inputResponses`.